The review-contract skill in Anthropic's Legal Productivity Plugin lists key review points for each clause category in a contract. For limitation of liability, they are the cap amount, carveouts (exceptions to the cap), mutual vs. unilateral, and consequential damages. For indemnification, they are scope, mutual vs. unilateral, cap, IP infringement and data breach. For IP (intellectual property) ownership, the points are pre-existing IP, developed IP, work-for-hire, license grants and assignment.